A developer writing TypeScript or Python code against the AgentMail SDK may need inbox, message, thread, draft or attachment workflows, and also domain, allow/block list, pod, webhook or WebSocket ones. Signing up an agent programmatically is another such task. In the Claude marketplace's AgentMail plugin, which provides agents with their own email addresses, this SDK work is the job of the component called `agentmail`.